Anthropic's Claude for Financial Advisors security and compliance webinar, scheduled for October 20, 2026, followed the product's launch webinar. After that launch event, Anthropic compiled the security and compliance questions that wealth management firms had asked most often. The plan was for Dor Fledel, listed as Product at Anthropic, to answer those questions one by one and then take live questions from attendees.